**A teammate repointed `store.database_url` at our pooler, which runs in transaction mode. Anything else to change on the self-hosted Claude Managed Agents side?**

Yes, two settings just moved along with it. On a server with `store.backend: postgres`, both `store.listen_database_url` and `store.migrate_database_url` default to whatever `store.database_url` holds, so both now lead to the pooler. A pooler in transaction mode can carry neither of those connections. The first is the single connection on which the server listens for notifications, and the second is the one that the `migrate` command uses.

Give each a connection string that avoids the transaction-mode pooler. Their environment variables are `CMA_STORE__LISTEN_DATABASE_URL` and `CMA_STORE__MIGRATE_DATABASE_URL`.